A language-learning app wants instant feedback on practice sentences. Its developer copied the no-reasoning setting from a Claude Haiku 5.5 request, `thinking: {"type": "disabled"}`, into a new request for Claude Sonnet 5.5. The Claude API answered with a 400 `invalid_request_error` whose message begins:

```text
To turn thinking off on this model, send "thinking": {"type": "between_tools"} instead of {"type": "disabled"}.
```

Claude Sonnet 5.5 uses `"between_tools"` where Claude Haiku 5.5 uses `"disabled"`. She corrects the request and keeps effort at `high` or lower:

```json
{
  "thinking": {"type": "between_tools"},
  "output_config": {"effort": "high"}
}
```

Under this setting Claude Sonnet 5.5 does not think before responding. Short updates that it writes between tool calls are returned as `thinking` blocks.